Dial by Name Directory is a group of Zoom Phone API endpoints covered by three granular OAuth scopes, as listed in the Zoom plugin's `oauth` skill in anthropics/knowledge-work-plugins. `phone:read:directory` lists users, `phone:write:directory` adds them and `phone:delete:directory` deletes them. Each comes with an `:admin` or `:master` suffix. The site-specific endpoints, such as "List users in a directory by site", use the same three scopes as the general ones.

```
phone:read:directory:admin
phone:read:directory:master
phone:write:directory:admin
phone:write:directory:master
phone:delete:directory:admin
phone:delete:directory:master
```